The clean-data-xls skill from Anthropic's anthropics/financial-services repository applies its fixes one category at a time, in this order: whitespace, casing, number conversion, dates, then deduplication. After each category, Claude is told to show the user a sample of what changed and get confirmation before moving to the next. The skill also calls for a before/after summary of what changed.